Hannah, a freelance translator on a paid Claude plan, keeps a sticky note with a single time on it for when her allowance comes back, and the note keeps being wrong. One time is not enough, because paid Claude plans have two types of usage limits. The session limit resets every five hours, counted from the first message she sends. The weekly limits reset once every week, at a fixed time assigned to her account. Rather than tracking these by hand, she can open Settings > Usage in Claude, where Current session shows the time remaining in the five-hour period and the page also gives her next weekly reset. One exception applies to the session limit: verified Ultra accounts don't have a five-hour limit.